# Questions and Answers: Lasting Approvals for Scheduled Tasks

In Claude Desktop on third-party (3P), a scheduled task runs a saved prompt in a new session each time. A lasting approval is one that carries over from run to run.

**Where can a user review and remove them?**
On the task's page, under **Always allowed**.

**Is everything that affects a run listed there?**
No. When a user gives **Allow for all tasks** to a plugin's own server, that approval can answer a run too, and the plugin's page is where it's listed. In version 19.56994.0 or later, a task also needs an approval to exchange files with a managed MCP server, and the task's page doesn't show it.

**What can a lasting approval for built-in tools cover, and does it expire?**
It can cover a shell command, a file path, or a website, with no time limit. The built-in browser applies separate rules to sites on the private network.

**How long does a file deletion approval last?**
In the Claude tab, the prompt shown before Claude deletes files in a folder offers **Allow for 30 days**, or the number of days in the administrator's time limit. It applies to that folder and its subfolders until the date shown.

**Why might that deletion option be missing?**
It appears only for a folder chosen on the task itself, and never when the task's permission mode is **Auto**.

**Does Allow for all tasks on a Microsoft 365 write tool reach scheduled runs?**
In the Claude tab on version 20.12914.0 or later, yes, unless the administrator sets `mcpScheduledTaskApprovalLifetimeDays` or sets `mcpPersistentAlwaysAllowEnabled` to `false`.